**What's in the Cowork Design plugin?**

*Quick one: is the Design plugin in Claude Cowork only for handoff specs?*

It covers more than handoff. The Design plugin for Claude Cowork handles critique, design system management, UX writing, accessibility audits, research synthesis and dev handoff, running from exploration through to pixel-perfect specs. Besides /design-handoff, which generates developer handoff specs from a design, it includes a skill named /ux-copy. Use /ux-copy when you want interface text written or reviewed, such as microcopy, error messages, empty states and CTAs (calls to action).